A whole 12-second creator-style video can lose its authenticity because of one still image. If the avatar edit made with `nano-banana-2` comes out looking polished and AI-rendered rather than like a real creator's selfie, the full clip inherits that look. The QuickDesign skill gives the reason: in its UGC (user-generated content) workflow the edit serves as Segment 1's `@Image1` reference for Seedance R2V, the reference-to-video mode, and Seedance takes its first frame from it.